Hana, a data analyst, watched a colleague approve a routine edit to a file in their project folder. She then searched the Claude Code telemetry labels for the kind of check behind that prompt and found none that fit.

Nothing is missing. Claude Code's OpenTelemetry event `claude_code.safety_event` names each check in its `category` attribute, and a prompt has "no category" when no `category` value names its check. The `default` mode prompt for an edit inside the working directory is such a prompt. Approving it leaves the call with only its `tool_decision` event to check, while declining it is recorded as `"user_rejected"`.

The term matters only for Claude Code v2.1.307 through v2.1.311, the versions that send safety events, and those sessions stop at their next feature-flag refresh if they fetch flags. From v2.1.312 the event isn't sent at all.